**`thread.tool_runner()`**

`thread.tool_runner()` in Python gives you the SDK's beta tool runner on a message thread helper that already exists. A message thread (Claude API beta `message-threads-2026-08-12`) holds a conversation on the server for a short time, and the helper manages its requests. The C# and Go forms take the tools as an argument:

```
TypeScript, Java  thread.toolRunner()
C#                thread.ToolRunner(tools)
Go                thread.NewToolRunner(tools)
PHP               $thread->toolRunner()
Ruby              thread.tool_runner
```